Each prompt sent in Claude Code sets off a sequence of steps before a reply comes back. According to the Claude Code team, Claude first gathers context, then acts, then checks what it did, going around again when necessary, and finally responds. The person at the keyboard then reviews the outcome manually and decides what to ask for next. The team refers to this prompt-initiated cycle as the "agentic loop."